**Q: Am I right that giving the host the URLs is normally enough to point out infringing material in a DMCA notice?**

Usually, yes, provided they are precise. The standard in DMCA §512(c)(3), as quoted by the takedown skill in the ip-legal plugin of Anthropic's claude-for-legal repository, is "information reasonably sufficient to permit the service provider to locate the material." The skill's guidance is that URLs alone are usually enough to meet it, and it adds the instruction to be precise. In practice its send mode asks for specific permalinks to the infringing material. It also gathers a description of how the material infringes and screenshots or evidence with the timestamp and URL visible.